To read a ClickUp document, change one of its pages, or make a new document or page through Claude, three tools are available. Reading matches `readDocument`, page updates match `updateDocumentPage`, and creation matches `createDocumentOrPage`. They are three of the 13 tools of the ClickUp plugin, a Claude marketplace listing on claude.com that works through natural language commands.